`GET /v1/models` is the request behind the Models API, one of the APIs included in the Claude API at `https://api.anthropic.com`. Calling it lists the Claude models that are available, together with their details. It is one of the Claude API's non-beta APIs, alongside the Messages, Message Batches, Token Counting, Files and Skills APIs.

```http
GET /v1/models
```